**An IndexError on leading control characters**

The strings `'\x01'`, `'\x1b[31m'`, `'\x00'` and `'\x7f'` each begin with a control character, and each was verified to raise IndexError in the toml 0.10.2 Python encoder. When the character comes later in the string there is corruption in place of a crash: `'a\x01b'` is written as `"ax01b"`, having lost its escape backslash. Anthropic's run1-toml difference report (code-migration-kit-with-claude-code) judged the scratch-baseline port's claim of malformed output "true and understated" on this evidence. The function at fault is `_dump_str`.